# Worked Example: Writing Up a Revenue Beat

In Anthropic's financial-services repository, the earnings-reviewer plugin's earnings-analysis skill requires an explanation for each key metric that beat (exceeded) or missed (fell short of) estimates. Step 5 of its workflow illustrates the format with sample figures:

```
■ **Revenue Beat by 3% Driven by Strong DTC Performance**

Revenue of $13.5B exceeded our estimate of $13.1B by $400M (3%) and consensus
of $13.2B by $300M (2%). The outperformance was driven primarily by Direct-to-
Consumer channels, which grew 18% YoY (vs. our 12% estimate), offsetting
weaker-than-expected wholesale (-5% vs. flat estimate). Management cited strong
digital demand and successful product launches (Pegasus 40 running shoe, new
Jordan colorways) as key drivers. DTC now represents 42% of total revenue vs.
38% a year ago, demonstrating successful channel shift strategy.
```

The bold headline states how large the beat was and what caused it. The paragraph then measures the variance twice, in dollars and percent, against the analyst's own estimate and against consensus. It sets the driver's year-over-year (YoY) growth beside the estimate and cites management's explanation.

For any beat, Step 5 poses four questions: what drove the outperformance, whether it was one-time or sustainable, whether management guided higher, and how it affects the investment thesis. Had revenue missed, the questions would be what went wrong, whether the cause was company-specific or industry-wide, whether management is taking corrective action, and how the thesis is affected.

The sample's contrast between direct-to-consumer and wholesale sales is a channel comparison, one of the views that Step 6 formalizes. That step breaks performance down by business segment (for multi-segment companies), geography, product category and channel (retail, wholesale, e-commerce). It identifies what outperformed and underperformed expectations, trends against prior quarters, and management's outlook commentary for each area.